Every connection that NVIDIA OpenShell blocks produces an unrequested draft rule opening that host and port to all methods and paths. Since no agent proposed it, the reviewer in the openshell-policy quickstart of anthropics/claude-quickstarts skips the proof, turns it down, and leaves it out of the session's count. Such drafts are named `allow_<host>_<port>`, and the rejection is marked `gateway_draft`.